A school librarian, Dmitri, completed four Claude Academy courses on his personal Claude account before joining his district's Claude organization with the same email address. He wants two of them credited at work and planned to retake them from scratch.

Retaking isn't needed. Signed in with the organization, he opens Your learning, where a banner shows how many of his courses count elsewhere and offers to move them. The confirmation lists each course, he picks only the two he wants, and nothing moves until he confirms. Courses can't be moved between Claude accounts with different email addresses.

Afterward, people who can view the organization's reports see the moved courses with his progress and dates. His quiz scores are never shared.